A backend developer is adding an admin screen to his company's recruiting software. Staff should be able to open one of their Zoom calling lists, edit it, or remove it once a hiring round ends.

All three actions share a single path in the Zoom Auto Dialer API, where `{callListId}` stands for the ID of one call list. The Zoom plugin for Claude, in anthropics/knowledge-work-plugins, lists them in its Auto Dialer reference:

```
GET    /dialer/call-lists/{callListId}
PATCH  /dialer/call-lists/{callListId}
DELETE /dialer/call-lists/{callListId}
```

GET retrieves the list (operation ID `GetCallListbyID`), PATCH updates it (`UpdateCallList`), and DELETE deletes it (`DeleteCallList`). The HTTP method alone selects the action, so his screen builds the URL once from the base `https://api.zoom.us/v2` and switches methods. The update method is PATCH, and the reference lists no PUT operation for this path.